**Collecting several details in one prompt**

An event organizer's MCP server registers attendees for an adults' pottery workshop. Its developer, Hana, currently asks for name, email and age in three separate exchanges and checks each value by hand.

One form mode elicitation can gather all three. Elicitation is the Model Context Protocol (specification 2026-07-28) mechanism for servers to ask users for information through the client, and its `requestedSchema` is a restricted JSON Schema describing the expected answer:

```json
{
  "method": "elicitation/create",
  "params": {
    "mode": "form",
    "message": "Please provide your contact information",
    "requestedSchema": {
      "type": "object",
      "properties": {
        "name": { "type": "string", "description": "Your full name" },
        "email": { "type": "string", "format": "email", "description": "Your email address" },
        "age": { "type": "number", "minimum": 18, "description": "Your age" }
      },
      "required": ["name", "email"]
    }
  }
}
```

Only `name` and `email` are required. Clients can use the schema to generate a form and validate input before sending. An accepted result carries the values in `content`:

```json
{
  "action": "accept",
  "content": {
    "name": "Monalisa Octocat",
    "email": "octocat@github.com",
    "age": 30
  }
}
```